Lena runs the internal tooling dashboard at a game studio. Her developers have installed many add-ons for Claude Code, and she wants to chart which ones actually get used, by name, so she knows what to keep maintaining.

Claude Code 2.1.352 added `OTEL_LOG_TOOL_NAMES` for this kind of question. It affects what Claude Code logs through OpenTelemetry: it adds the names of MCP, skill and plugin items to the events. Those names appear in three places, namely the tool events, the `skill_activated` events and the `plugin_loaded` events.

The option logs names without tool inputs. Lena will see which MCP tool, skill or plugin was involved, but `OTEL_LOG_TOOL_NAMES` does not add the inputs that were passed to a tool.